`bootstrapUrl` is a key in Claude Desktop's managed configuration. For an organization running a Claude apps gateway, it connects Claude Desktop to the same gateway that serves Claude Code. Set it to `<listen.public_url>/user/bootstrap`, where `listen.public_url` is the gateway's public URL from `gateway.yaml`. From that address Claude Desktop works out the OAuth issuer, performs the same device-code sign-in against the gateway, and takes its configuration from the response. The endpoint needs Claude Code v2.1.203 or later on the gateway server and a `desktop` key in the user's matching policy.